A chess-coaching site has its prompts tuned for `claude-haiku-4-5-20251001` and wants separate AI helpers for openings, tactics and endgames, each of which can be inspected or stopped alone. Must the team change models or providers first?

The fit is session threads in Claude Managed Agents, where each agent of a multiagent session works in its own thread. The feature is in beta and uses the beta header `managed-agents-2026-04-01`. It is offered in beta on the Claude API, Amazon Bedrock, Claude Platform on AWS, and Claude Models on Google Cloud (Anthropic managed).

The site's model is supported. So are `claude-opus-4-8`, `claude-sonnet-4-6` and `claude-opus-4-5-20251101`, among others. If the team later wants to try a different model, the supported list also includes `claude-fable-5-2`, `claude-mythos-5-2`, `claude-opus-5-6`, `claude-sonnet-5-6` and `claude-haiku-5-5`.